# Worked example: from an impact assessment to a tracked plan

This example follows a hypothetical run of the reg-gap-analysis skill from the ai-governance-legal plugin in Anthropic's claude-for-legal repository.

**The trigger.** An in-house lawyer has an AI impact assessment (AIA) from the aia-generation skill. It flags a regulatory obligation for one system, and coverage is uncertain. Obligations flagged by an AIA feed the gap analysis when coverage is uncertain or the regulation is new, so the lawyer runs:

```
/ai-governance-legal:reg-gap-analysis "EU AI Act high-risk provisions"
```

**An unclear provision.** Suppose one requirement is genuinely ambiguous. The skill notes that the EU AI Act has significant unresolved interpretive questions, and it does not claim authority to resolve them. Its instructions have Claude name the ambiguity, give the conservative read, and flag it for outside counsel if it is material.

**The citations.** One citation in the draft is tagged `[EUR-Lex]` and another `[web search — verify]`. The tags show where each came from. The lawyer checks the second one first, because the skill says that `verify` tags carry higher fabrication risk. It also warns that fabricated or misquoted citations in filed materials have resulted in sanctions.

**The ending.** Claude closes with a next-steps decision tree per the `## Outputs` section of the plugin's CLAUDE.md file. It adapts the five defaults (draft the X, escalate, get more facts, watch and wait, something else) to this analysis, since they are a starting point. The lawyer picks a branch.

**The file.** The result is saved as a dated markdown document. Its remediation plan table serves as a tracker, with statuses updated as items close.